A timestamp such as the last activity in an open file, or the time a resource was attached, can be passed to a Model Context Protocol (MCP) client as an annotation. It is written as an ISO 8601 string like "2025-01-12T15:00:58Z" rather than as a number. The 2026-07-28 schema places this moment of last modification in the optional `Annotations` field called `lastModified`.

```typescript
interface Annotations {
  audience?: Role[];
  priority?: number;
  lastModified?: string;  // ISO 8601, e.g. "2025-01-12T15:00:58Z"
}
```